**Starring, archiving and marking as read without a search**

Starring an email, archiving it or marking it as read are IMAP operations that the email-agent demo can perform directly, with no search to locate the message. This works because the demo, part of the anthropics/claude-agent-sdk-demos repository, stores the IMAP server's UID for emails synced after its schema was migrated. The stored value lives in `imap_uid`, the column that the `add-imap-uid.sql` migration puts on the `emails` table.